**Sort OAuth endpoints by who makes the request**

Ask of each OAuth URL whether a browser or Claude requests it. A Claude Enterprise member's browser opens the authorization endpoint, so the member's device must reach it, either publicly or over a corporate network that the device is on. Claude requests the rest: metadata, the token endpoint and, where dynamic client registration is used, its endpoint. If any of those isn't public, it belongs on the MCP tunnel's tunnel hostname, an address that only Claude can connect to, which is also why the authorization endpoint can't go there.